To confirm that Claude API requests go through the intended workspace when splitting zero data retention (ZDR) traffic from 30-day retention traffic, one request per workspace is the test. If ZDR access hasn't been turned on yet, pick a model with no data retention requirement. The value to compare with the workspace's ID comes back in the `anthropic-workspace-id` response header.